**Q: I'm new to this. Now that Chat and Cowork are one thing, how do I tell Claude to switch into the mode where it actually runs code and edits files?**

You don't have to. In the unified Claude experience for Claude Enterprise, every conversation starts as a chat, and Claude makes the call to upgrade it to a workspace when the task needs to do something: run code, create or edit files, analyze a dataset, or work across connected tools. The upgrade doesn't open a new thread. Claude continues the same conversation in an isolated cloud sandbox managed by Anthropic, then returns the finished work for you to review. For questions, brainstorming, or summarizing text that you paste in, Claude usually stays in chat.